A developer at an architecture studio has finished a folder of files that he wants the studio itself to own as a packaged add-on, so that it belongs to the organization and not to him. He wonders whether he must first register an empty entry and then attach the files in a second step.

One call does both. In the beta organization Plugins API on the Claude platform, the Create Plugin endpoint makes an organization-owned Plugin together with its first version, and the request does so by uploading that version's files:

```
POST /v1/organizations/plugins
```

After the request, the Plugin exists with the organization as owner, and the uploaded files are its first version. When he later changes the files, he uses a different endpoint, Create Plugin Version, at `POST /v1/organizations/plugins/{plugin_id}/versions`.